The team behind a fleet-maintenance dashboard manages nearly all AWS permissions through IAM. Out of habit, the developer grants Anthropic access to the company's encryption key that way, and the key check in the Claude Console fails.

For customer-managed encryption keys (CMEK) on AWS KMS, Anthropic's role needs access in the key policy itself. Access granted through IAM instead of the key policy is a known cause of failed verification. To see what the key policy currently says, he prints it with the AWS CLI:

```bash
aws kms get-key-policy \
  --region <REGION> \
  --key-id <KEY_ARN> \
  --policy-name default
```

If the output grants nothing to Anthropic's role, he adds the access to the key policy and then runs **Verify** once more.